A developer at a packaging manufacturer has blocked out a week to write code that pulls data from the company's maintenance software. He has not looked at whether the software's maker already offers a way in.

That is the first thing the `custom-connector` skill in the Claude for Manufacturing plugin checks. According to the skill, a vendor has often already shipped an MCP server, quietly, without announcing it anywhere the customer would see. It calls this the most common good outcome and also "the one most likely to be missed." When such a server exists, nothing needs building, and an admin only has to turn it on. The skill says that recognizing this and walking an admin through switching it on is worth more than a week of wrapper code, which is why the check comes first rather than as an afterthought.